Arjun's script for placing a new analyst into a team's access group came back with HTTP 403. His bank uses Claude Enterprise, and his error handler threw away the response body, leaving him with just the number.

The script uses the Add RBAC Group Member endpoint of the Claude API, `POST /v1/organizations/rbac_groups/{rbac_group_id}/members`, which adds a User to an RBAC Group for Claude Enterprise organizations only. One error code specific to this endpoint carries status 403: `sandbox_egress_restricted`. It appears as the value of `error.details.error_code` in the response body.

Arjun should keep the body and check that field. The status number alone does not settle the matter, because the endpoint can also return the general HTTP errors that apply to any method.